**We have a one-off script that sends a big report to the Claude API exactly once. Will turning on prompt caching make that single call cheaper?**

No. With Claude API prompt caching, the first request is billed at full cost, so a lone call saves nothing. The savings come only from subsequent requests that reuse the cached context. In the TypeScript SDK, adding `cache_control: { type: "ephemeral" }` at the top level of `client.messages.create` is worthwhile when the same report will be sent again in later requests. Those repeat calls are cheaper for the cached portion, by an amount that depends on the model's cache read price. For a script that runs once and never reuses the report, there is no later request to benefit.